**New to this, so apologies if it's obvious. I was trying out self-hosted Claude Managed Agents, made a couple of agents, ran some sessions, restarted the server, and everything vanished. Did I break it?**

Most likely you were running without a database, which is the default. In that state the server holds agents, sessions, session history, and similar data in memory, and a restart erases all of it.

Set up a database if the data should outlast a restart. The self-hosted Claude Managed Agents server then stores agents, sessions, and their history in that database, which you run along with the server and the sandboxes.